Game masters use a tabletop campaign tool to generate descriptions of towns and taverns mid-session. The tool shows a spinning dice icon until the Claude API returns the finished text, and the whole table goes quiet waiting. The developer added rotating trivia to the loading screen, which hasn't helped.

Streaming addresses the wait more directly. With streaming enabled, the model starts sending back its response before the full output is finished. Users see the text in real time, which can significantly improve how responsive the application feels, so the game master can begin reading aloud from the opening lines.

The application also gains flexibility. It can process the output as it arrives, update its user interface piece by piece, or carry out other tasks in parallel. This tool could append each new piece to the description panel while loading the town's map from its own database.